Eight tools, five named with a `list_` prefix and three with a `get_` prefix, appear on one Claude marketplace listing for a meeting-memory product. The first group is `list_calls`, `list_commitments`, `list_folders`, `list_team` and `list_people`. The second group is `get_call_summaries`, `get_capabilities` and `get_transcript`. All eight belong to Vylo, which records a user's meetings and writes clean English notes.